A company that sells a contract-drafting assistant built on Claude has a law-firm customer that will keep the retained data in its own Amazon S3 bucket. The firm's cloud engineer asks what will appear in the AWS account before anyone runs anything.

Enterprise Frontier Safeguards (EFS) on Claude Platform supports this as a customer-held bucket, and Anthropic publishes its CloudFormation template for inspection. The template defines seven IAM roles, one for each purpose: ingest, read, maintenance, media-erasure, verify, transcripts and review. Every name follows the pattern `anthropic-efs-${RoleDigest}-<purpose>`, as in `anthropic-efs-${RoleDigest}-media-erasure`. The published copy shows each role's full policy, which answers the engineer's question.

That copy is for review only, and it carries the placeholder `o-xxxxxxxxxx` as the organization ID. When setup time comes, the customer runs only the file from the **Connect storage** dialog box.